**Our admins locked the Claude Code sandbox to managed domains only. I figure that makes the block list in my own settings file useless. True?**

No, your block list still applies. Claude Code merges `sandbox.network.deniedDomains`, the list of domains blocked for sandboxed commands, from every settings source the session loads, and it does so even when `sandbox.network.allowManagedDomainsOnly` is set.

That managed key locks the allowlist, meaning the sandbox honors only the allow entries defined in managed settings. Denials are handled differently: a domain denied in any loaded source joins the merged list. Since a denied domain stays blocked even when an `allowedDomains` entry matches it, you can still block a host that the managed allowlist permits.